Mei leads a two-person team building a booking site for yoga studios. She has a jumble of notes for her coding agent and no idea how to lay them out, whether as long paragraphs, a table or a config format.

The notes go into CLAUDE.md, the file Claude reads at the start of every Claude Code session, and Claude Academy's AI-native SDLC playbook offers an example to copy the layout from. Written for an insurer's customer portal, it is a markdown file with a title and four headed sections, each holding short bullets. Shortened to one bullet per section, it reads:

```markdown
# Claims portal
## Commands
- Build: make build
## Conventions
- Every endpoint needs a test in claims-api/tests.
## Architecture
- Only claims-api talks to claims-core. The portal never calls it.
## Things Claude gets wrong
- Do not bump dependency versions; the platform team owns them.
```

Mei can sort her notes under the same four headings.